Kenji builds internal software for a consulting firm and is stuck between two designs. A fixed button would run the same instructions on the same material every time. A blank chat box would leave each consultant to work out how to describe a complex job to Claude.

Prompts in the Model Context Protocol (MCP) sit between these options. An MCP prompt is a set of user and assistant messages defined on an MCP server, and it gives Claude a structured starting point for a complex task. Parameterization keeps it flexible, because the prompt's function can accept values that are interpolated into the text.

Kenji could define a formatting prompt on his server with this Python signature:

```python
def format_document(doc_id: str):
```

The instructions are predefined, while `doc_id` changes with each consultant's need. His MCP client passes the chosen value through `get_prompt` and sends the resulting messages to Claude.